Telling normal LLM variance apart from a real problem takes more than a score, so participants in the StockPilot workshop (Code with Claude 2026) compare their number with a reference range. For tasks that fail, the workshop directs attention to the column headed Why. The range is printed on the summary line, and both it and the Why column appear in the output of the StockPilot eval CLI, which is run with `uv run evals`.